**We're shipping an auto mode where users barely interact after kickoff. What should the opening message to Claude Opus 4.8 contain?**

Put three things in that first human turn: the task, the intent behind it, and any relevant constraints. Make the description clear, accurate, and well specified. For a refactoring job, for instance, state which module to change, why the change is wanted, and which interfaces must stay as they are.

Claude Opus 4.8 is more autonomous than prior models, so this pattern suits it. A complete brief up front helps maximize its autonomy and intelligence. It also keeps down the extra token usage that follows user turns, since the model reasons more after each one. The fewer interactions your coding product requires, the more that first message has to carry.